**Q: Can the Claude Enterprise per-user cost report show what kind of Slack activity our Claude Tag spend came from?**

Add `group_by[]=claude_tag_category` to the legacy `GET /v1/organizations/analytics/user_cost_report` call; otherwise `claude_tag_category` isn't populated. The spend categories for Claude Tag (Claude in Slack) are `engaged` (a person addressed Claude in a channel or thread), `proactive` (Claude responded without being addressed), `scheduled` (a scheduled routine ran), `monitoring` (Claude watching a channel it was asked to monitor) and `dm` (direct messages with Claude). Usage that isn't Claude Tag gets null, and new categories may be added over time.

This report includes only cost attributed to a user account, so Claude Tag usage in Slack channels is left out. It requires a Claude Enterprise plan and the `read:analytics` scope.